**How do I archive an issuer with curl?**

*Could someone paste a working curl command for archiving a federation issuer in the Claude API? I'm unsure what to send as the body.*

Send a POST with no body:

```bash
curl https://api.anthropic.com/v1/organizations/federation_issuers/$FEDERATION_ISSUER_ID/archive \
    -X POST \
    -H 'Content-Length: 0' \
    -H 'anthropic-version: 2026-10-21' \
    -H "Authorization: Bearer $ANTHROPIC_API_KEY"
```

Set `FEDERATION_ISSUER_ID` to the ID of the issuer, the registered external OIDC identity provider you are archiving. Don't let the name `ANTHROPIC_API_KEY` mislead you: the variable must hold an OAuth access token with the `org:admin` scope, from `ant auth login --scope org:admin` or a workload identity federation rule. An Admin API key is not accepted. The request fails with a 400 if a live federation rule still references the issuer.